**From 7% extra to 73% extra as waits lengthen**

If every message in a Claude Sonnet 5.5 conversation arrives after a wait of at least 6 minutes, the 1-hour prompt cache was the cheaper option in Anthropic's triage tests, and its lead grew with the wait. Measured by re-billing the rival sessions' tokens at 1-hour prices, the rival's premium climbed from 7% (6 minutes) through 9% to 10% (20 minutes) to between 66% and 73% (45 minutes); direct run-to-run comparison gave 64% to 80% for the longest wait. The rival was the 5-minute cache held open with keep-alive requests.